# Design note: a lead agent with three predefined subagent entries

**Context.** We are defining a lead agent in Claude Managed Agents, a beta feature that uses the header `managed-agents-2026-04-01`. It works on our codebase and delegates to two agents we built earlier.

**Type.** The `multiagent` field uses `multiagent_20261001`, which has three optional members: `workflows`, `subagents` and `advisor`. Each is switched with `{"type": "enabled"}` or `{"type": "disabled"}`. Existing agents may still carry the older `coordinator` type; this new one does not use it.

**Members.** Both `workflows` and `subagents` are enabled by default. We want only subagents, so `workflows` has to be disabled explicitly. The `advisor` is disabled by default and we leave it out. Turning it on later would mean supplying its required `model`.

**Predefined agents.** The optional `predefined_agents` list, available on enabled `subagents` and enabled `workflows` alike, is capped at 20 entries. We use all three permitted entry forms: a string ID, an `agent` object whose optional `version` is set to 4, and `{"type": "self"}`.

**Tools.** The task needs no web access. The `agent_toolset_20260401` entry sets `auto` as the default permission policy and turns off `web_fetch` and `web_search` individually through `configs`.

```json
{
  "name": "Lead engineer",
  "model": "claude-opus-5-6",
  "tools": [
    {
      "type": "agent_toolset_20260401",
      "default_config": { "permission_policy": { "type": "auto" } },
      "configs": [
        { "name": "web_fetch", "enabled": false },
        { "name": "web_search", "enabled": false }
      ]
    }
  ],
  "multiagent": {
    "type": "multiagent_20261001",
    "subagents": {
      "type": "enabled",
      "predefined_agents": [
        "agent_abc123",
        { "type": "agent", "id": "agent_def456", "version": 4 },
        { "type": "self" }
      ]
    },
    "workflows": { "type": "disabled" }
  }
}
```